**Setting thinking depth after an upgrade**

An engineer upgrading a Claude API integration to Claude 4.6 or a newer model will want some say over how much thinking goes into each answer. On these models the lever for that depth is effort. It comes paired with a configuration change: requests written for earlier generations with extended thinking should be converted as part of the same migration. The configuration they should be converted to is adaptive thinking. Leftover `budget_tokens` settings cause a 400 error from Claude 4.7 onward.